**Q: Surely the only way a Claude Managed Agents agent can hit our internal API is `bash` plus an API key?**

There is a narrower route: a custom tool, which your application runs on the agent's behalf. Your application keeps the API key, so the agent needs no `bash` and no credential. In Claude Managed Agents (beta), add it to `tools`, shown here in Python:

```python
{
    "type": "custom",
    "name": "lookup_order",
    "description": "Look up one order by its ID.",
    "input_schema": {
        "type": "object",
        "properties": {"order_id": {"type": "string"}},
        "required": ["order_id"],
    },
}
```

Leaving `lookup_order` on `always_allow`, the custom tool default that passes every call to your application unchecked, is reasonable under two conditions: the tool only reads, and your application checks each call. For a support agent, that check confirms the order belongs to whoever sent the ticket.